**Selecting fast mode in a Claude API token-count request**

High output-tokens-per-second inference, known as fast mode, is selected in the Claude API with the value `"fast"`; the other named value is `"standard"`, and null is allowed too. Whether a beta header must accompany `"fast"` depends on the model, and for the models that need one it is `fast-mode-2026-02-01`. In the body of `POST /v1/messages/count_tokens`, the optional parameter that takes these values is `speed`.

```json
"speed": "standard"
```